An admin at an online tutoring company has a short spreadsheet of office and server addresses and wants Claude API keys to work only from them. The beta IP allowlisting feature takes those addresses and denies covered requests from anywhere else.

With the **IP allowlist** toggle on, the admin clicks **Add entry** on the Security page of the Claude Console. In a Claude Enterprise organization, the button is **Add IP range**, on the **Organization and access** page in claude.ai. The field accepts one or more addresses or ranges at once, separated by commas:

```
203.0.113.5, 203.0.113.0/24, 2001:db8::/32
```

Pressing Enter adds them. To finish, the admin clicks **Save** and confirms, because the list does nothing until it is saved.